**Collector configuration channels for direct provider deployments of Office agents**

Direct provider deployments of Office agents authenticate against their own model provider (Amazon Bedrock, Google Vertex AI, or a gateway) rather than Claude.ai. They supply a custom OpenTelemetry collector through one of three configuration channels: a manifest URL parameter, an Azure Entra ID directory extension, or a bootstrap endpoint response. All three use the same two keys, `otlp_endpoint` and `otlp_headers`. The channels apply only to Microsoft Office deployments; Google Workspace add-ins are configured separately.